`AIAssistantAudioDelegate` is the audio handler in the AI Meeting Assistant pattern of the Zoom plugin's Meeting SDK Linux guide. It subclasses `IZoomSDKAudioRawDataDelegate` and has two members: a WebSocket client for AssemblyAI's real-time transcription and an AI client for Anthropic or OpenAI. Whenever `onMixedAudioRawDataReceived` fires, it forwards the mixed audio buffer over the WebSocket.

```cpp
class AIAssistantAudioDelegate : public IZoomSDKAudioRawDataDelegate {
    WebSocketClient transcription_ws;  // AssemblyAI WebSocket
    AIClient ai_client;                 // Anthropic/OpenAI

    void onMixedAudioRawDataReceived(AudioRawData* data) override {
        // Stream audio to real-time transcription
        transcription_ws.send_audio(data->GetBuffer(), data->GetBufferLen());
    }
};
```